When a general counsel inherited an AI governance setup from a departing colleague, she had no idea what had been configured. Before touching anything, she wanted to see the current settings laid out.

Running `/ai-governance-legal:customize`, a skill in the AI Governance plugin of Anthropic's anthropics/claude-for-legal repository, gives her that view. After reading the config, the skill tells Claude to show a grouped map of the practice profile, with a one-line summary of each current value. The groups are company, regulatory footprint, risk posture, people, use case registry, AI system inventory, vendor AI governance, AI policy commitments, impact assessment house style, workflow and integrations.

Claude is then to ask: "What would you like to adjust? Pick a section, or describe the change in your own words." She can read the existing values before choosing what to edit.